Commands, architecture, gotchas and conciseness are the quality criteria by which the CLAUDE.md Management plugin, listed in the Claude marketplace, judges a repository's project memory files. The evaluation covers every CLAUDE.md file that a scan of the repository turns up. Both the scan and the evaluation are carried out by the plugin's skill named claude-md-improver.